**Q: The Claude Code installer finished with no errors, but typing `claude` does nothing useful. Did the install fail?**

The install finished, but your shell can't find the `claude` command. The wording depends on where you run it:

| Platform | Message |
| :- | :- |
| macOS | `zsh: command not found: claude` |
| Linux | `bash: claude: command not found` |
| Windows CMD | `'claude' is not recognized as an internal or external command` |
| PowerShell | `claude : The term 'claude' is not recognized as the name of a cmdlet` |

For all four, verify and correct your PATH, the list of folders your shell searches for commands. On macOS and Linux, the native install puts the `claude` launcher in `~/.local/bin/`. Windows has one exception: if the error began right after Claude Code updated, restore `claude.exe` from its backup instead.